Team and Enterprise users who want Claude to stop asking before each Teams chat message, channel post, or channel reply have a date to note: December 9, 2026. On or after that day, they can make the choice themselves for any such tool in the Microsoft 365 connector, provided that their admin has allowed it at the same level. Organizations with HIPAA enabled are excluded. The option, on both the admin's side and the user's, is named Always allow.